**`session.error` events and unstored outputs**

`session.error` events report any agent outputs that a self-hosted Claude Managed Agents server couldn't store. List them after waiting for outputs to sync and before downloading through the preview Files API. The request uses two betas, `managed-agents-2026-04-01` and `self-hosted-files-2026-12-09`. In the Python SDK, with a client pointed at your server:

```python
betas = ["managed-agents-2026-04-01", "self-hosted-files-2026-12-09"]
errors = client.beta.sessions.events.list(
    session_id, types=["session.error"], betas=betas
)
```